**Q: How does GPLv3 say it protects users, and what protects the authors?**

According to the preamble of the GNU General Public License version 3, developers who use it protect users' rights in two steps: they assert copyright on the software, and they offer the license, which gives legal permission to copy, distribute and/or modify it. For developers' and authors' protection, the GPL explains that there is no warranty for the free software. For the sake of both users and authors, modified versions must be marked as changed, so that their problems are not wrongly attributed to authors of previous versions. The anthropics/skills repository reproduces this preamble in its third-party notices for FFmpeg 7.0.2.